`run_review` is the async runner in the Claude Cookbook recipe "Build a scheduled repository reviewer", published August 26, 2026 and written with the Claude Agent SDK for Python. It loops over the messages that `query()` streams and pattern-matches each one. On an `AssistantMessage`, it prints every non-empty `TextBlock` through `clip`, the recipe's own length-capping helper, and appends the `name` of every `ToolUseBlock` to `outcome.tools_attempted`. The cap stops one long reply from flooding a scheduled log.

```python
async for message in query(prompt=prompt, options=options):
    match message:
        case AssistantMessage(content=blocks):
            for block in blocks:
                match block:
                    case TextBlock(text=text):
                        line = text.strip()
                        if line:
                            print(f"[{label}] {clip(line)}")
                    case ToolUseBlock(name=tool_name):
                        outcome.tools_attempted.append(tool_name)
```